**Keeping the upgrade diff small**

A veterinary-supply shop's order assistant still sends Claude an outdated request layout for its remote stock server. The developer has an afternoon and wants to know which lines change and which stay.

The assistant uses the MCP connector, a beta Messages API feature for remote Model Context Protocol (MCP) servers, with the deprecated header `mcp-client-2025-04-04`. The migration goes as follows:

1. Change the beta header to `mcp-client-2025-11-20`.
2. Delete `tool_configuration` from the `mcp_servers` entry.
3. Leave `type`, `url`, `name` and `authorization_token` untouched.
4. Add an object with `"type": "mcp_toolset"`, called an MCPToolset, to `tools`.

```json
{
  "mcp_servers": [
    {
      "type": "url",
      "url": "https://mcp.example.com/sse",
      "name": "stock",
      "authorization_token": "YOUR_TOKEN"
    }
  ],
  "tools": [
    {
      "type": "mcp_toolset",
      "mcp_server_name": "stock",
      "default_config": {"enabled": false},
      "configs": {"tool1": {"enabled": true}}
    }
  ]
}
```

Here `default_config` and `configs` replace an old `allowed_tools` array that named only `tool1`.